In `anthropic` 1.x, `httpx2` is the library that performs HTTP work for the Claude API's Python SDK. It is a maintained fork of `httpx`, which filled the same role throughout the 0.x releases. During a 0.x to 1.x upgrade, modules containing `import httpx` or `from httpx` deserve a look, because they may hand `httpx` objects to an SDK whose HTTP layer is now `httpx2`.